Writing the client program for a property-management agent, Aisha reaches the point where the agent asks to use one of her company's own tools. She isn't sure whether her program should work out for itself if the call is permitted, perhaps by reading the Terraform file.

The server makes that decision. For a Claude Managed Agents custom tool defined under `tools.custom` in the Anthropic Terraform provider's `anthropic_beta_agent` resource, the server evaluates `permission_policy` for each call. It reports the decision in `evaluated_permission` on the call's `agent.custom_tool_use` event.

Aisha's client therefore reads `evaluated_permission` on every such event, because the evaluation happens call by call. The decision is allow, ask or deny. Allow means running the tool and sending `user.custom_tool_result`, ask means answering with `user.tool_confirmation` first, and deny means leaving the tool unrun.